**Two approval prompts that look identical**

Fatima's review dashboard asks an operator to approve tool calls. When several requests arrive in parallel they look alike, and she has been guessing by arrival order which answer belongs to which request. The Claude Agent SDK for Python supplies identifiers that end the guessing.

Version 0.1.52 exposed `tool_use_id` and `agent_id` in `ToolPermissionContext`, the context object for a permission request, specifically for distinguishing parallel permission requests. Fatima keys each pending prompt by `tool_use_id` and labels it with `agent_id`.

Her logging hooks can identify agents as well. Version 0.1.46 had already added `agent_id` and `agent_type` fields to the tool-lifecycle hook inputs `PreToolUseHookInput`, `PostToolUseHookInput` and `PostToolUseFailureHookInput`. Running 0.1.52 or later gives her both sets of fields, one for the permission prompts and one for the hooks.